An engineering lead must choose a language model for a translation product and cannot judge the output quality himself. He wants to know how another company made the call.

The manga startup Orange evaluated various AI models' capabilities together with professional translators, according to Anthropic's case study. Rei Kuroda, Orange's VP of Studio Localization/Head of International Business, described the outcome: "Our existing model couldn't solve several issues, but Claude 3 Opus solved every issue that we had. Our translators were very surprised and strongly recommended Opus for translation." The method the lead can borrow is to compare several models and have working translators assess them. The verdict is Kuroda's account of Claude 3 Opus on Orange's own manga translation issues.